**Q: I'm drafting setup notes for new hires. Which install commands for Anthropic's `ant` CLI should I list, and for which systems?**

List three, each labeled with its platform. The install script covers macOS, Linux and Windows Subsystem for Linux (WSL):

```bash
curl -fsSL https://platform.claude.com/install/ant.sh | sh
```

Homebrew is the macOS package route:

```bash
brew install anthropics/tap/ant
```

Building from source uses `go install`, and your notes should flag that it requires Go 1.26.11 or later:

```bash
go install github.com/anthropics/anthropic-cli/v2/cmd/ant@latest
```

A Mac user can pick either the script or Homebrew, while someone on Linux or in WSL would use the script. Anyone taking the Go route should also confirm that `$(go env GOPATH)/bin` is on their `PATH`, since the binary is placed there.